# Omni, Emergent and ClickHouse Compared

Three companies interviewed for "The Claude Code guide for startups" (Michael Segner, August 20, 2026) described how working with Claude Code carried over into the products they sell. Each reported a different kind of benefit.

| Company | Speaker | What carried over |
|---|---|---|
| Omni | Chris | Design ideas |
| Emergent | Mukund | A debugging method |
| ClickHouse | Alexey Milovidov, co-founder and CTO | A tool for building product agents |

**Omni** borrowed ideas. Chris said the team drew on Anthropic's "file vs embedding approach," which emboldened it to keep its own product simple and avoid a lot of the complexity that a RAG (retrieval-augmented generation) pipeline would have added. The team also saw how Claude Code's harness, the software around the model, let users do things in parallel, and it adapted some of those concepts into its own UI.

**Emergent** gained faster diagnosis. Its app builder also uses Anthropic models behind the scenes, so when a behavior shows up in the product the team can quickly debug locally via Claude Code and tell whether it is model behavior or a harness issue. Mukund said this "tremendously helped improve our triage cycles."

**ClickHouse** built its own AI agents into its product, among them an agent in the SQL console and an AI SRE (site reliability engineer). Milovidov said the company uses Claude Code to build and iterate on them.

Alongside these accounts, the guide records a pattern that its interviewers heard repeatedly. A startup builds an internal agent with Claude Code, uses it internally, and depending on the response promotes it to a customer-facing product, often using the Claude API, SDK, or Claude Managed Agents.